`"auto"` is a Claude Agent SDK permission mode that uses a model classifier to review actions such as shell commands and network requests. Each action the classifier reviews is either allowed or blocked. The mode suits autonomous agents that still want safety guardrails on tool use. TypeScript applications select it through `permissionMode`, and Python applications through `permission_mode`:

```python
options = ClaudeAgentOptions(permission_mode="auto")
```